**Reading an accuracy of 0.8000 at question 50**

A running accuracy of 0.8000 after 50 of 100 questions, at a pace of roughly 5 to 8 seconds per question, is a snapshot from one recorded run and not a final score. Claude 3 Haiku wrote the answers and Claude 3.5 Sonnet graded them, so current models should be expected to give different absolute numbers. The process printing these interim figures is the end-to-end evaluation in Anthropic's Claude Cookbook guide to retrieval augmented generation, dated July 2, 2024.